**A 10am planning session, booked by either version of the code**

An example Python calendar agent on `claude-opus-5-6` reports an existing 2pm to 3pm meeting on Monday, March 30 and schedules a planning session for 10am to 11am. That reply comes from a manual `while` loop that uses `list_calendar_events` and `create_calendar_event`, and it also comes from a rewrite about half as long. The shorter program has no manual loop and keeps each schema beside the function it describes. Those savings come from moving the two tools to the Claude SDK tool runner, called through the beta path `client.beta.messages.tool_runner()`.